Meeting two conditions out of three isn't sufficient when a vendor's customer applies to Anthropic for zero data retention (ZDR) on Claude Platform. Take a company that is established, verifiable by Anthropic from public records, and under a direct agreement with the vendor: it still has to use the vendor's product for its own internal business use. If what it does is buy API access from the vendor, it has a `passthrough` user profile, and the end-customer application won't get it ZDR.